# Worked example: tracing CLAUDE.md imports in Claude Code

In Claude Code, writing `@path/to/import` in a CLAUDE.md instructions file expands the named file and loads it into context alongside the CLAUDE.md. This example follows the imports for a developer working on Windows.

**Step 1: the project file.** The CLAUDE.md at the repository root contains:

```text
See @README.md for project overview and @package.json for available npm commands for this project.

- git workflow @docs/git-instructions.md
```

All three files load with the CLAUDE.md.

**Step 2: a nested import.** Suppose `docs/git-instructions.md` contains its own import:

```text
- branch naming @branches.md
```

Relative paths resolve from the file that holds the import, not from the working directory. The line therefore loads `docs/branches.md`, not a `branches.md` at the root. Imports can continue recursively this way, up to a maximum depth of four hops.

**Step 3: a personal import.** The developer keeps notes outside the repository and references them from the user-scope file `~/.claude/CLAUDE.md`:

```text
@C:/Users/me/docs/api-conventions.md
```

Forward slashes are required here. On Windows, an import path that separates folders with backslashes doesn't load.

**Step 4: approval.** Claude Code shows an approval dialog for imports in project-level memory files that resolve outside the working directory. The import in step 3 sits in a user-scope file, so it loads without that dialog: Claude Code trusts imports from `~/.claude/CLAUDE.md` and `~/.claude/rules/` like other personal configuration. That trust applies everywhere except Cowork sessions on the desktop.